**How a broken permission handler shows up in Claude Code telemetry**

Suppose an Agent SDK `canUseTool` callback returns an invalid result, the tool named by `--permission-prompt-tool` does the same, or the input stream closes before a pending permission request is answered. In each case the permission prompt request has failed. Claude Code's `claude_code.tool_decision` event reports these failures with the `source` value that it also uses for settings, flags and permission modes, so that value alone doesn't prove a rule matched. The value is `"config"`.